The somatic callers for nf-core/sarek 3.7.1, chosen through the `--tools` parameter, number three in the sarek reference of Anthropic's Bio-Research plugin:

- `mutect2`: GATK Mutect2
- `strelka`: Strelka2 somatic
- `manta`: structural variants

One of these names shows up twice in that reference. Besides its somatic entry, `strelka` is also listed among the germline callers, where it is described as Strelka2 germline.